The tester on a small team receives a Windows video app that compiled cleanly, yet launching it shows only this message:

```
The code execution cannot proceed because sdk.dll was not found.
```

The Zoom plugin's build errors guide for the Zoom Video SDK for Windows attributes this to the SDK's DLLs being absent from the output directory, the folder where the build places its results. In the project layout that the guide expects, `SDK/bin/` holds `sdk.dll` along with many other DLLs, and these are meant to be copied to the output. Copying `sdk.dll` alone would leave the others behind.

The guide's fix is a command entered in Visual Studio under Build Events → Post-Build Event → Command Line:

```cmd
xcopy /Y /D "$(SolutionDir)SDK\bin\*.*" "$(OutDir)"
```

As an alternative, all DLLs in `SDK\bin\` can be copied to the output directory by hand.